App log lines from both deployment modes end up in the same troubleshooting bundle, whichever mode of Claude Desktop created it. A bundle made in standard Claude Desktop (the claude.ai sign-in mode) carries lines from Claude Desktop on third-party (3P), and the reverse holds too. Two outputs work this way: the diagnostic report, and the `.zip` file from **Help > Troubleshooting > Show Logs in Finder**, a menu item that Windows calls **Show Logs in File Explorer**.